**What a path-matching write check overlooks**

Symlinks, the difference between `/etc` and `/etc/`, and the content being written all escape a file-write check made of hard-coded path patterns. The plugin-dev hook migration guide raises these faults against a script-running command hook for Write calls in a Claude Code plugin. That hook rejects a path only when it contains `..` or begins with `/etc/` or `/sys/`, using tests like these:

```bash
[[ "$file_path" == *".."* ]]
[[ "$file_path" == "/etc/"* ]] || [[ "$file_path" == "/sys/"* ]]
```

In the guide the script is called `validate-write.sh`.